`block.type` is what a Python app matches on to render progress updates, Claude's notes between tool calls. The `response` below comes from `client.beta.messages.create` on a supported model such as `claude-opus-5-5`, with `thinking={"type": "adaptive", "display": "updates"}` and `betas=["thinking-display-updates-2026-08-18"]`, since the setting is in beta on the Messages API.

```python
for block in response.content:
    match block.type:
        case "thinking" if block.thinking:
            print(f"Update: {block.thinking}")
        case "tool_use":
            print(f"Tool call: {block.name}")
        case "text":
            print(block.text)
```

The guard `if block.thinking` passes over the empty reasoning blocks.